**Worked Example: A Cancellation Flow on Kodif**

Fellow's experience with Kodif, a support automation platform that uses Claude in Amazon Bedrock, shows how several parts of the product relate to one workflow. The details come from Anthropic's case study of Kodif.

**The kind of task.** Cancellations, like refunds, are among the complex workflows that Kodif's autonomous customer service agents handle. Kodif CEO Chyngyz Dzhumanazarov calls them highly sensitive use cases, and he said that Claude 3.5 Sonnet delivers the best accuracy, which is crucial for them. Kodif had tried multiple AI models with mixed results before choosing Claude for accuracy and for deployment flexibility in Amazon Bedrock.

**How such automations are built.** On Kodif, support teams write instructions in natural language, and the resulting automation interacts with multiple tools like Shopify. Every automation carries detailed reasoning for its decisions, so a team can see and debug what the AI did.

**How the agent sounds.** Kodif valued Claude's ability to understand and maintain brand voice through customizable personas. A company is not limited to a simple preset like "friendly" or "supportive." It can supply detailed brand instructions to keep communication consistent.

**What happened at Fellow.**
1. A customer initiated a cancellation.
2. Often, the customer realized that they had forgotten to add items to the order.
3. The easy modification process encouraged adding products instead of canceling.
4. Overall order values increased.

Fellow found that the streamlined cancellation process led to increased revenue. The case study presents this as an example of a support interaction turning into a revenue opportunity.